Naming an app in every message isn't necessary when working with Claude. After a person has linked a service such as Linear or Google Drive through a connector, Claude is able to draw that service into the chat unprompted whenever it suits the request. This behavior, in which Claude suggests connected apps, depends on two things: the app has been connected beforehand, and it matches what the person wants done.